A summer intern is asked to review a populated pitch deck for appearance only. She finds a "table" whose columns are divided by `|` characters and a chart shrunk to the size of a stamp, and she wants a list of what else to look for.

The Formatting part of the Final Quality Checklist in the pitch-deck skill, from Anthropic's anthropics/financial-services repository, supplies one. The skill populates investment banking PowerPoint templates, and before delivery it has Claude check that:

- text has sufficient contrast against all backgrounds;
- tables are actual table objects, not pipe- or tab-separated text;
- charts and tables fill their designated areas, with no thumbnails;
- bullet formatting is consistent within each section;
- font sizes match across same-level boxes;
- no content extends beyond slide boundaries.

The skill explains that text-based tables never align properly, cannot be formatted consistently and look unprofessional.